A freelance podcast editor installs a plugin so that Claude can look through his recorded interviews. His very first request is refused with a message saying that credentials are missing.

The message is `Access token is required`, error code `-32001`, from the Zoom MCP server, the endpoint that exposes Zoom tools to Claude. According to the troubleshooting guide in the partner-built Zoom plugin (GitHub repository anthropics/knowledge-work-plugins), it appears when the plugin's bundled connector has no token available. With no token, no Authorization header is sent to the Zoom MCP endpoint.

The editor needs to set the environment variable that holds his Zoom access token:

```bash
export ZOOM_MCP_ACCESS_TOKEN="YOUR_ACCESS_TOKEN"
```

After that, he either restarts Claude Code or re-enables the Zoom plugin.